**Why a push to another GitLab branch doesn't update plugins**

An engineer who pushes plugin changes to a feature branch of a GitLab marketplace project will see no sync start in the claude.ai organization. Organization sync takes its content from the project's default branch, and a push has to land on that branch to trigger anything. The trigger itself applies when **Sync automatically** is on for the marketplace. GitLab configurations, which this sync requires, are in public beta.